Once a Go program knows the ID of a role-based access control (RBAC) group, the path `/v1/organizations/rbac_groups/{rbac_group_id}` supports three operations in the Anthropic Go SDK. Removing the group is a DELETE that yields `*anthropic.DeletedRBACGroup`, made by `client.Organization.RBACGroups.Delete`. Modifying it is a POST, made by `Update`, the only one of the three that takes a params value. Reading it is a GET, made by `Get`. Modifying and reading both yield `*anthropic.RBACGroup`.

```go
// client is the SDK client, ctx is a context.Context, groupID is a string
group, err := client.Organization.RBACGroups.Get(ctx, groupID)

var body anthropic.OrganizationRBACGroupUpdateParams
updated, err := client.Organization.RBACGroups.Update(ctx, groupID, body)

deleted, err := client.Organization.RBACGroups.Delete(ctx, groupID)
```